Rate limit charts are a feature of the Usage page in the Claude Console, launched on September 5, 2025. They let you monitor two things over time: how much of your Claude API rate limits you are using, and your caching rates. Both are viewed in the Console itself, on the Usage page.